Tomasz runs finance at a regional theatre. The bookkeeper who handles monthly payroll has given notice, and nobody else knows how the workflow is done. He needs to decide how to hand it over before she goes.

This is the kind of case that the `what-if-the-steward-built-this` skill is meant for. The skill comes with What If the Steward Built This, a plugin in the Claude marketplace by Lex from SigmaStudioz. Its description says to use it for succession or vendor access decisions that could leave a team unable to run a critical process itself, and it gives the example of loading the skill when the only person who knows a workflow is leaving. Tomasz's payroll handover is a succession decision: if it goes badly, the theatre could be left unable to run payroll on its own.